Marking a test as passing without looking at evidence is blocked in the example Claude Code config of Anthropic's GitHub repository anthropics/cwc-long-running-agents. Until the agent has opened a screenshot, console log or similar evidence, writes to the results file `test-results.json` are denied. Claude is told by the project's CLAUDE.md not to attempt a workaround. The hook that enforces the block is called `verify-gate`.